**From newcomer to MCP maintainer**

"How do I get involved?" is a very common question from people looking to invest in the Model Context Protocol (MCP) ecosystem. A newcomer starts in the Discord, following relevant Interest Groups, joining live calls and taking part. Next come offers to facilitate calls and use cases contributed to SEPs (MCP proposals) and other work. Working Group contributions follow when the person feels ready for deliverables. Sustained contribution can get them noticed by Working Group maintainers and nominated as a maintainer. This path is the on-ramp in SEP-1302 (2025-08-05), a Final proposal that omits later changes.